**Claude sent a value that isn't an allowed choice**

Suppose a tool parameter accepts only a fixed set of values, and a tool call from the Claude API contains something else. Either strict mode has not been enabled for the tool, or the set of options has grown too big; these are the likely explanations. Reducing the number of entries in the enum is one way to correct it. Demonstrating acceptable values through sample inputs is the other, using `input_examples`.